**Do finished background agents disappear from `/tasks`?**

*In my experience, a background agent in Claude Code drops off `/tasks` the second it's done. Also, should `/install-github-app` open in a background session?*

The first behavior is outdated. Claude Code 2.1.208 (July 14, 2026) kept completed background agents listed in `/tasks` until cleanup, where earlier versions removed them the moment they finished. On your second question, the same release stopped `/install-github-app` and the `/mcp` settings menu from opening in background sessions. A later release, 2.1.216 (July 20, 2026), changed how those two commands behave in background sessions: when no client is attached, they park a "needs input" request in the agent view.